# Decision Guide: Canvas Rendering or Raw Media in the Zoom Video SDK for Windows

The advice here comes from the video-sdk/windows skill in the partner-built Zoom plugin for Claude (anthropics/knowledge-work-plugins).

**If the application only needs to display video,** choose the Canvas API, which the skill recommends for most use cases. The SDK renders to the application's HWND (window handle) with no YUV conversion required. The skill lists hardware-accelerated rendering, absence of artifacts, simple code, better performance, automatic scaling on resize and built-in aspect ratio handling as its advantages.

**If the application processes or supplies media itself,** use the raw features: capture and injection of YUV I420 video and of PCM audio. Four samples at github.com/zoom/videosdk-windows-rawdata-sample cover them. VSDK_getRawVideo captures YUV420 frames, VSDK_getRawAudio captures PCM audio, VSDK_sendRawVideo acts as a virtual camera and VSDK_sendRawAudio acts as a virtual mic.

**For raw data memory,** the skill says always to use heap mode, because stack mode can cause issues with large video frames:

```cpp
init_params.videoRawDataMemoryMode = ZoomVideoSDKRawDataMemoryModeHeap;
init_params.shareRawDataMemoryMode = ZoomVideoSDKRawDataMemoryModeHeap;
init_params.audioRawDataMemoryMode = ZoomVideoSDKRawDataMemoryModeHeap;
```

**If the need is another feature,** several have a matching sample. Recording to Zoom cloud pairs with VSDK_CloudRecording, custom command messaging with VSDK_CommandChannel, and live transcription with VSDK_TranscriptionAndTranslation, which shows live captions. The skill's feature list also includes session management, screen sharing, live streaming to RTMP endpoints, chat, and C# support with full .NET Framework integration.

**If unsure where to begin,** open VSDK_SkeletonDemo, the minimal session join marked as the starting point.